**Q: I added `{type: agent_toolset_20260401}` to my Claude Managed Agents config with nothing else. Web access is opt-in, so my agent has no search or fetch tools, right?**

No, it has both. In Claude Managed Agents, a bare `{type: agent_toolset_20260401}` enables all eight tools in the prebuilt toolset: `bash`, `read`, `write`, `edit`, `glob`, `grep`, `web_fetch` and `web_search`. To keep the two web tools off, name each one in the toolset's `configs` list and disable it:

```yaml
type: agent_toolset_20260401
configs:
  - name: web_fetch
    enabled: false
  - name: web_search
    enabled: false
```

Always list both web tools this way instead of relying on the API default. An open-ended or general-purpose job is no reason to leave them on; enable one only when the task names something that needs it.